Each new Claude model release changes the per-model cost figures, so a number written down earlier may no longer hold. The claude-api skill's cost guide leaves most such figures unstated for this reason, and any measured figure it does quote yields to newer published data. Fetching that data is a required step before sizing savings, and it lives on Anthropic's Pricing and Cost Optimization pages.